**Task budgets (beta) with Claude Opus 5.6**

Task budgets, currently in beta, are suggested for agentic work when you migrate Messages API code to Claude Opus 5.6. The suggestion is listed for five starting models: Claude Opus 4.8, Opus 4.7, Opus 4.6, Opus 4.5 and Opus 4.1. It is framed as something to try. It doesn't appear among the steps for Claude Opus 5, Claude Opus 5.5 or the Sonnet starting models.